**The `purview_sensitivity_labels` field**

`purview_sensitivity_labels` is a field in the Claude Compliance API's Get file metadata response (`GET /v1/compliance/apps/chats/files/{claude_file_id}`). It holds the Microsoft Purview sensitivity labels that the file had when it was uploaded, and its value is one of Found, NotApplicable, Unreadable, NotChecked or null. The values are taken from unsigned text inside the file. That makes them a signal to alert on, and not proof of how the file is classified.